A team that reaches Claude Haiku 5.5 through Amazon Bedrock is not limited to the toolset when it replaces Claude Haiku 4.5's `computer_20250124` tool. The `computer_toolset_20260801` toolset is one route to computer use. Amazon Bedrock also lets Claude Haiku 5.5 take a second declaration, which is a beta option: the `computer_20251124` tool, sent along with the `computer-use-2025-11-24` beta header.